**Once Enterprise Frontier Safeguards is configured, is there any ongoing staffing, or is it set-and-forget?**

Plan for ongoing work: people at your organization must review Safety Cases after setup. The reason is storage. Enterprise Frontier Safeguards (EFS, in beta on Claude Platform) with customer-owned storage, meaning your own bucket, needs Anthropic Human Review turned off. With that review off, the job of reviewing Safety Cases falls to your team.

Reviewers are one of three roles that EFS requires, next to the cloud admin who creates the bucket and the Organization Admin who connects it in the Claude Console. Identify your reviewers during planning, before you connect the bucket.